**Q: I added my gateway's `ANTHROPIC_API_KEY`, yet Claude Code in VS Code still seems to run on my claude.ai login. What did I miss?**

Probably the approval. When you're also signed in to claude.ai, an API key doesn't take over until you approve it. Before you send a message, set the key and the LLM gateway's base URL in your shell, run `claude`, and approve the key when asked. In Bash or Zsh:

```bash
export ANTHROPIC_BASE_URL=https://llm-gateway.example.com
export ANTHROPIC_API_KEY=sk-gateway-key
claude
```

Until that approval, both interactive CLI sessions and the VS Code extension continue with the claude.ai login. Afterward, `/status` shows which credential source is active.